Devon is writing the data model for a status board that shows which of his company's cloud-run Claude tasks are running, stopped or broken. His first draft throws an exception on any state missing from a hard-coded list.

The board can read the `status` field from the Compliance API's List remote sessions endpoint (`GET /v1/compliance/apps/sessions/remote`), which lists Cowork sessions in Anthropic-managed cloud environments. `status` is a string giving the session's lifecycle state. Four values are the states that the owning product surface exposes: `active`, `paused`, `archived` and `failed`. A fifth, `pending`, is a brief transient state that resolves before any transcript content exists.

The exception should go. A client is expected to treat an unrecognized `status` value as an unknown state rather than an error, so Devon adds an "unknown" category and keeps processing. He needs no "deleted" category, since deleted sessions are not returned.